**Cache-read rate, cache-write rate and cache lifetime**

Prompt caching on Claude Platform leaves an agent loop's resending in place but changes its price. The prefix, the already-cached start of the prompt, is charged at the cache-read rate, which is a tenth of the input price or less depending on the model, and it processes faster. Only new content in a turn pays the cache-write rate of 1.25x. The cache lasts 5 minutes by default, long enough for loops whose turns arrive seconds apart.